**Writing a parser for the Compliance API Activity Feed. Which event type means a human at Anthropic saw our data, and where's the explanation?**

Match on `anthropic_access`. Access Transparency, the feature that records Anthropic's access to your data, delivers an event of that type to your Activity Feed whenever someone at Anthropic views your data. To learn why the access happened, look up the event's reason in the reason codes, which describe the types of reasons Anthropic would access content.

Bear one limit in mind when interpreting the output. Access Transparency doesn't cover every piece of data in your organization, so the events describe only access within its coverage. The fully automated safety monitoring check produces no `anthropic_access` event either, and no person sees your content at that step.